**Q: I tweaked a SQL view in the healthcare documents server. That means a `SCHEMA_VERSION` bump and everyone deleting their database, right?**

Not for a view. In the anthropics/healthcare documents server's SQLite schema, views and triggers are dropped and recreated every time the database is opened, so an edit to one reaches existing databases automatically. The breaking change is dropping a column: that needs a `SCHEMA_VERSION` bump and forces every user to delete their database.

For either kind of schema change, the contracts `verify` skill says to open the real database read-only afterwards and check that this value did not move:

```sql
PRAGMA user_version
```